**A first test from the terminal**

Chloé, an operations engineer at a software company on Enterprise, wants to see real output before she commits to building a report on colleagues' saved Claude instructions. One terminal command is enough for the test.

The Claude Compliance API lists members' personal preferences at `GET /v1/compliance/organizations/{org_uuid}/user_preferences`. The endpoint is in beta and serves Enterprise organizations only. Chloé puts her organization's UUID in `ORG_UUID` and her key in `ANTHROPIC_COMPLIANCE_API_KEY`, then runs:

```bash
curl https://api.anthropic.com/v1/compliance/organizations/$ORG_UUID/user_preferences \
    -H 'anthropic-version: 2026-10-21' \
    -H "Authorization: Bearer $ANTHROPIC_COMPLIANCE_API_KEY"
```

The call sets `anthropic-version` to `2026-10-21` and sends the key as a bearer token in the `Authorization` header. The endpoint's documented headers are `anthropic-version` and an optional `x-api-key`, which this call omits. A successful request returns status 200 with the first page of members in `data`.